Managing credentials securely gets harder as an organization grows and accumulates more Claude API keys and other secrets. At that point it helps to have a single encrypted place for them, precise control over who may view or use each key, a trail of every access and change, and a simple way to rotate keys regularly. A Key Management System, or KMS, provides those benefits centrally, and many such systems connect with popular cloud platforms and development tools as well.